**Who clones the repo before the agent starts?**

Code and input files have to be in the container before an agent can work on them, and the party that puts them there depends on the Claude Managed Agents (beta) environment type. For `cloud`, Anthropic does it: `file` and `github_repository` resources are mounted for you. For `self_hosted`, where the container is yours, an orchestrator that you run performs the fetch or clone ahead of dispatch. It learns what to retrieve from pointers passed at session creation through `sessions.create(metadata={...})`.